The founder of a logistics company is selling his business and hears that his bankers will write to buyers several times. He asks what the different letters are and when each one matters.

Anthropic's process-letter skill, in the Investment Banking plugin of the anthropics/financial-services repository, distinguishes four types of letter in a sell-side M&A process. The initial process letter goes out with the teaser (an anonymous one-page company summary) or the CIM (Confidential Information Memorandum), and it outlines the process and the requirements for an indication of interest, or IOI. IOI instructions give the specific requirements for those first-round indications. The second round or final bid letter tells buyers how to submit binding offers after diligence. The management meeting invitation sets out logistics for in-person management presentations. Deciding which of the four is needed is step 1 of the skill's workflow.